`case … in`, Ruby's pattern-matching form, does not work for type narrowing in Sorbet-checked code that uses the Anthropic SDK for Ruby. Sorbet never narrows through it, and in a file marked `typed: strong` Sorbet rejects it outright as an untyped branch. The anthropic-sdk-ruby CLAUDE.md lists the forms that do narrow: `case … when Klass`, `is_a?`, and `grep` with a model class, as here:

```ruby
content.grep(Anthropic::Models::ToolUseBlock)
```